Both hosting options of Microsoft Foundry, hosted on Anthropic and hosted on Azure, show interleaved thinking under the Messages API only. Interleaved thinking is what Claude does when it reasons about a tool's output ahead of the next call or the final answer. Neither option has an entry for it under Managed Agents, even though the two options differ in which models they support on the Messages API.